`claude_code_self_hosted_orchestrator_spawn_hook_slots` and `claude_code_self_hosted_orchestrator_spawn_hook_slots_busy` report the total and the busy `spawn-runner` hook slots of the Claude Code self-hosted orchestrator, the optional process that starts runners as sessions queue. The `--hook-concurrency` flag sets the total. When every slot is busy, the orchestrator waits for a free slot before it polls for sessions. Both series require Claude Code v2.1.348 or later, and self-hosted environments are in public beta on Team and Enterprise plans.